Two symptoms point to two different mistakes when asking the Claude Messages API for status lines during thinking. A rejected call with status 400 can mean that the `thinking-display-titles-2026-12-01` beta header was left off while `thinking.display` said `"titles"`. A response with no status lines can mean that the request wasn't able to get them, for instance because it didn't stream, and the API then substituted the behavior of `"omitted"`. Both cases concern thinking titles, a beta feature.